**Since Access Transparency is on, it should log Anthropic access to the bucket we brought for EFS too, right?**

Not on Claude Platform at present. There is currently no Access Transparency record for data in customer-owned storage, such as the bucket you use with Enterprise Frontier Safeguards (EFS). Finding zero `anthropic_access` events in your Compliance API Activity Feed tells you nothing, in either direction, about what sits in that bucket.

A separate record exists on your side. With customer-owned storage, Anthropic's systems write your Sealed Safety Data to the bucket and read it back to run automated safety monitoring. For an Amazon S3 bucket, consult AWS CloudTrail in your own AWS account to see what it records about Anthropic's calls.